**How to Write a Claude Code Command Hook That Respects Environment and Project Settings**

These steps draw on examples from the advanced hook reference in the plugin-dev toolkit's hook-development skill (anthropics/claude-plugins-official). A command hook is a script that receives JSON on stdin.

**Step 1: Decide whether to run at all.** Conditional execution lets a script leave early based on its environment. To validate only in CI, test `$CI`:

```bash
if [ -z "$CI" ]; then
  echo '{"continue": true}' # Skip in non-CI
  exit 0
fi
```

To exempt a trusted user from detailed checks, compare `$USER`:

```bash
if [ "$USER" = "admin" ]; then
  exit 0
fi
```

The reference names three uses for this: different behavior in CI versus local development, project-specific validation and user-specific rules.

**Step 2: Read the input.** Capture stdin with `input=$(cat)`, then extract the needed field with jq. The reference's examples use `jq -r '.tool_input.command'`, `jq -r '.tool_input.file_path'`, `jq -r '.tool_name'` and `jq -r '.tool_result'`.

**Step 3: Load project settings.** Dynamic configuration moves into the project directory with `cd "$CLAUDE_PROJECT_DIR" || exit 1`, so the script exits 1 if that fails. It then checks for `.claude-hooks-config.json` and, when the file exists, reads one key:

```bash
strict_mode=$(jq -r '.strict_mode' .claude-hooks-config.json)
```

A value of `true` selects strict validation, and anything else selects lenient validation.

**Step 4: Create the config file.** The reference's example holds three keys:

```json
{
  "strict_mode": true,
  "allowed_commands": ["ls", "pwd", "grep"],
  "forbidden_paths": ["/etc", "/sys"]
}
```